Claude Code resolves its configuration through a precedence order of settings layers, and one of them is the flag-settings layer. A program that uses the TypeScript Agent SDK fills that layer by handing over a settings object written inline, a string of JSON, or the path of a settings file. All three go in the same place, the `settings` option. To alter this layer while the program is running, call `applyFlagSettings()`.

```typescript
const asObject = { settings: mySettings };               // inline object
const asJson = { settings: JSON.stringify(mySettings) }; // inline JSON string
const asPath = { settings: "/srv/app/settings.json" };   // file path
```